# Annotated payloads: the issuer and rule that admit one Idira SWA workload to the Claude API

Workload Identity Federation lets a workload swap its Idira Secure Workload Access (SWA) JWT-SVID, a short-lived token carrying a SPIFFE ID, for an Anthropic access token. Two JSON objects describe the trust.

## Federation issuer

```json
{
  "name": "swa-prod",
  "issuer_url": "https://acme.secretsmgr.cyberark.cloud/api/swa/trust-domains/prod.example.com",
  "jwks": { "type": "discovery" }
}
```

The issuer is registered in `discovery` mode. To obtain `issuer_url`, call `https://<tenant>.secretsmgr.cyberark.cloud/api/swa/trust-domains/<trust-domain>` on the Secrets Manager API. Send `Authorization: Token token="$TOKEN"`, where `TOKEN` is a Secrets Manager access token, and `Accept: application/x.secretsmgr.v2+json`. The URL is the response's `jwt.discovery_endpoints.oidc_discovery_url` minus the trailing `/.well-known/openid-configuration`.

Before relying on it, verify that Anthropic can fetch the public keys. From outside your network, with no credentials, request `oidc_discovery_url` and compare `issuer` with your issuer URL; the match must be exact. Then request `jwks_uri` and confirm that `keys` has entries.

## Federation rule

```json
{
  "name": "swa-prod-my-service-account",
  "issuer_id": "fdis_...",
  "match": {
    "subject_prefix": "spiffe://prod.example.com/k8s-nodegroup/ns/my-namespace/sa/my-service-account",
    "audience": "https://api.anthropic.com"
  },
  "target": {
    "type": "service_account",
    "service_account_id": "svac_..."
  },
  "workspace_id": "wrkspc_...",
  "oauth_scope": "workspace:developer",
  "token_lifetime_seconds": 600
}
```

Despite its name, `subject_prefix` here holds the whole SPIFFE ID, and `audience` is `https://api.anthropic.com`. Together they give access to only this workload. The `target` names the service account that the workload acts as. In this example, `oauth_scope` is `workspace:developer` and `token_lifetime_seconds` is `600`.